**Briefing: names, classes and messages as parity surface**

*Subject.* The difference report for run1-toml, the first dogfood run of Anthropic's code-migration-kit-with-claude-code, which ported toml 0.10.2's `encoder.py` from Python to TypeScript twice: Translation A under the kit's rulebook and Translation B as a scratch baseline.

*What each port exposed (row 14).* A preserved every name and class. That included the `_dict: DictFactory` parameter and `TomlPreserveInlineDictEncoder`, with `TomlNumpyEncoder` and `TomlPathlibEncoder` kept as documented shims. B dropped `_dict`, dropped the numpy and pathlib encoders, renamed `TomlPreserveInlineDictEncoder` to `TomlPreserveInlineTableEncoder`, and gave its constructors options objects.

*Ruling.* The verdict was "rulebook right" for this migration's purpose, because grep-parity and scenario reuse depend on the surface. The report granted that B's surface was better greenfield TypeScript design, but rulebook section S0 (one class to one class) explicitly forbids that improvement, and S4 demands exact names, allowing no renames beyond case convention.

*Why the numpy encoder disappeared.* B turned the `dump_funcs` dispatch table into a `switch`. According to the report, that restructure forced B to delete `TomlNumpyEncoder` and reduce `TomlPreserveCommentEncoder` to duck typing, showing the table to be structural, not stylistic. The verdict was again "rulebook right".

*Error text (row 13).* A retained the truthiness guard `if (!f.write)` and the original message, "You can only dump an object to a file descriptor". B used `typeof sink?.write !== 'function'` with the rewritten message `"dump() requires a sink with a write() method"`. A won narrowly: the report counts messages as part of the observable parity surface, and B's stricter guard rejects a truthy non-callable `write` that Python accepts. The report asked that the exception mapping A improvised be codified as Amendment 8.